Players of a chess coaching app can request a deep engine analysis that runs for minutes. Sometimes a question typed during the analysis gets a quick reply, and sometimes it sits unanswered until the engine finishes. The developer had made one wait interruptible and missed another.

The app follows Anthropic's sample Python loop for async tools on the Claude Messages API, in which the application, not the API, does all the waiting for a slow call. That loop waits in two places:

- **During a hold.** Claude called only the `wait` tool while a call is running, and the loop leaves that wait call unanswered until a running call finishes or the time limit passes.
- **After Claude ends its turn** with a call still running. The loop waits up to 30 minutes for a result.

Once the loop accepts further user messages, a new one should stop the wait in both places.